# Help channel thread: a stock-check stream that throws before it starts

**Mira:** My PHP script should stream a stock check from the Claude API. It stops at `createStream` with `Unknown named parameter $model`. Did I mistype the argument?

**Tomas:** The spelling is fine. That message means the installed Anthropic PHP SDK is v0.4.0 or earlier. Those releases expect a single `$params` array, and named arguments like `model:` require v0.5.0 or newer. Upgrade with this:

```
composer require "anthropic-ai/sdk"
```

**Mira:** The call runs now. Where do my tool definitions go? I keep them in `$tools`.

**Tomas:** They go in the named `tools` argument, alongside the others. What do you need from the response?

**Mira:** The finished message, plus the number of tokens generated for our log.

**Tomas:** Then use `MessageAccumulator`, the SDK class that turns stream events into one complete message:

```php
use Anthropic\Lib\Streaming\MessageAccumulator;

$stream = $client->messages->createStream(
    model: 'claude-opus-5-6',
    maxTokens: 64000,
    tools: $tools,
    messages: [['role' => 'user', 'content' => 'Check the stock level of item A-100']],
);

$accumulator = MessageAccumulator::forMessages();
foreach ($stream as $event) {
    $accumulator->accumulate($event);
}
if (!$accumulator->isComplete()) {
    throw new RuntimeException('The stream ended early');
}

$message = $accumulator->message();
echo $message->usage->outputTokens, "\n";
```

**Mira:** Does the order of those calls matter?

**Tomas:** Keep it as written. `accumulate($event)` runs once per event inside the loop. `isComplete()` follows the loop and reveals a stream that was cut short. `message()` comes last and hands over the assembled result. Your token count is the camelCase property `outputTokens` under `usage`.

**Mira:** And the tool arguments are on `$message` too?

**Tomas:** Yes, already parsed. Input that wasn't valid JSON shows up empty, so validate it before you run the tool.